**I figured every Claude Console page on Claude Platform on AWS was checked against IAM actions. But a user with tight policies can open the Usage page. Is that a bug?**

That's expected. IAM action checks happen at the AWS gateway, and some Claude Console pages on Claude Platform on AWS send their requests straight to Anthropic, bypassing those checks. Usage is one. Cost, Logs, HIPAA compliance, and Spend limits behave the same way.

Three more pages bypass the gateway except for one element each:

- Rate limits, where the **Request higher limits** button uses the gateway.
- Agents overview, where the list of agents does.
- Compliance, where the **Compliance API** toggle does.

Console roles still matter: Developer has read access to usage, while Logs, HIPAA compliance, and Compliance require Admin.